Listing what a warehouse contains takes different syntax per dialect. On Snowflake, the schemas in a database and the tables in a schema come from `SHOW` statements:

```sql
SHOW SCHEMAS IN DATABASE my_database

SHOW TABLES IN SCHEMA my_schema
```

On BigQuery, datasets and then a dataset's tables come from `INFORMATION_SCHEMA`:

```sql
SELECT schema_name FROM INFORMATION_SCHEMA.SCHEMATA

SELECT table_name FROM `project.dataset.INFORMATION_SCHEMA.TABLES`
```

All four are the sample exploration queries given for schema discovery in data-context-extractor, a skill that generates company-specific data analysis skills and ships in the Data Analyst plugin of Anthropic's anthropics/knowledge-work-plugins repository.